The cached `hooks.json` of the Ralph Loop plugin for Claude Code is the file to edit when the plugin's Stop hook fails on Windows and must be pointed at Git Bash. The plugin's README gives its location as:

```
~/.claude/plugins/cache/claude-plugins-official/ralph-wiggum/<hash>/hooks/hooks.json
```

In that path the plugin's folder is named `ralph-wiggum`, and `<hash>` is a placeholder for the directory beneath it.